**Q: Failures before Dec 14, 2026: which calls?**

Three kinds of Claude API call already fail from a `limited` cloud sandbox in Claude Managed Agents (beta, header `managed-agents-2026-04-01`), and each fails whichever organization owns the key:

1. Creating or updating an `mcp_oauth` vault credential with a `refresh` block included (`Refresh` in C# and Go) returns 403.
2. Validating an `mcp_oauth` vault credential returns 400 with a key from the session's organization, and 400 or 403 with a key from another organization.
3. Changing memory returns 403. That covers creating, updating or deleting memory stores or memories, archiving a memory store, and redacting a memory version.

The other listed errors don't apply before that date. They reach sandboxes in stages from December 14, 2026.